**Turning on debug output for a Claude Code workflow run**

Debug output from Claude Code can be switched on for a GitHub workflow by editing the workflow file. Find the step that uses the Claude Code GitHub Action and look at its `claude_args` input, which passes command-line arguments on to Claude Code. Adding the `--debug` flag to that string is what enables the output.

```yaml
- uses: anthropics/claude-code-action@v1
  with:
    claude_args: "--debug"
```